`hook-linter.sh` checks Claude Code hook scripts for common issues and best practices. It is one of three utility scripts in the `scripts/` directory of the hook-development skill, part of Anthropic's plugin-dev toolkit. Its target is the hook scripts themselves, while `validate-hook-schema.sh` examines the hooks.json configuration file and `test-hook.sh` runs hooks with sample input.